App stores are out of reach for many phone users who lack credit cards or formal banking, according to Owen Henkel, who also called WhatsApp the main communication platform in Sub-Saharan Africa. Delivering education tools over WhatsApp therefore removes the need for a download or for banking access, and it works on basic smartphones. Henkel's organization, Rising Academies, took this route for both of its Claude-based tools: Rori for students and Tari for teachers.